**Using a supplier bid before the buyer has decided**

An estimator may want a supplier's bid used while the buyer's decision is still pending. The Claude for Manufacturing plugin permits this but does not count the bid as a sourced line, because that status requires a selection record documenting the buyer's stated choice. Until the record exists, the bid is cited with the words "a supplier quote, not awarded". The rule appears in `bid-comparison.md`, part of the `supplier-quote-request` skill, alongside the instructions for passing awarded bids to `quote-build`.